**Briefing for quality owners: where people decide in `ncr-writeup`**

Claude for Manufacturing's `ncr-writeup` skill drafts nonconformance reports (NCRs) and has two approval gates. The skill says that neither is a formality.

**Gate one comes before the NCR is final.** A quality owner confirms four things: the finding, the cited requirement, the suspect scope and the containment plan. The outcome is held in the NCR's `approval_state` field. A second skill, `root-cause-capa`, blocks anything customer-facing until that field reads `approved`.

**Gate two comes before anything reaches a customer.** When containment places suspect parts at or past a customer, the skill has Claude draft an escape notification, the message that tells the customer about them. The draft is produced automatically for speed, then shown, and a person sends it. The skill's wording is "Nothing goes to a customer unattended, ever."

**Filing stays with you.** Nothing is written back to the ERP or to the quality system. The NCR is a document that the quality owner files.

**What you review is in the reply.** Each document the skill produces must be printed there in full, on the reasoning that a document existing only on disk has been neither seen nor checked. A saved copy is allowed in addition, as Word or Excel and never as `.txt`, but a file cannot replace the printed text. A record passed on to another skill is handled differently: it is saved and summarised, not pasted as raw YAML.

**Expect to be asked for a name.** The name on an approval is requested from the person and is never taken from the account.